**Waiting one second for the server key, then using the client clock**

An MCP App widget in Claude can wait one second for its server-minted election key and use `Date.now()` if none has arrived. That key decides which widget copy stays live. In TypeScript, the widget's `toolresult` listener calls `resolveServerKey({ orderKey: sc.createdAt!, seq: sc.seq })` once the `createdAt` value in `structuredContent` (`sc`) is finite, which settles the promise `serverKeyReady`. Order matters: the `BroadcastChannel` must exist before `announce()` posts to it, so the `Promise.race` block comes below the channel setup and the `announce()` definition.

```ts
const channel = new BroadcastChannel("my-app-cart-supersede");

function announce() {
  channel.postMessage({ type: "hello", instanceId, orderKey, seq });
  channel.postMessage({ type: "born", instanceId, orderKey, seq });
}

const serverKey = await Promise.race([
  serverKeyReady,
  new Promise<null>((r) => setTimeout(() => r(null), 1000)),
]);
orderKey = serverKey?.orderKey ?? Date.now();
seq = serverKey?.seq;
keyFinalized = true;
announce();
```